**A listed URL, but the wrong one**

An application keeps a list of three allowed URLs for a risky step and rejects everything else. Planted text in a fetched page cannot add a fourth, yet it may steer Claude toward one listed URL over another, or change when Claude makes the call. Approved steps are open to the same influence. Developers using async tools, the Claude Messages API feature for late-arriving tool results, should expect this gap even when their own checks can't be bypassed.